A platform engineer at a furniture retailer is drafting three review workflows and wants to know which lines stay the same across them. In the Claude Code Action solutions guide (`docs/solutions.md` in anthropics/claude-code-action), the basic, progress-tracking and path-filtered pull request review examples share one skeleton. Each job runs on `ubuntu-latest`, grants three permissions, checks out the code, and then runs the action:

```yaml
    runs-on: ubuntu-latest
    permissions:
      contents: read
      pull-requests: write
      id-token: write
    steps:
      - uses: actions/checkout@v6
        with:
          fetch-depth: 1

      - uses: anthropics/claude-code-action@v1
        with:
          anthropic_api_key: ${{ secrets.ANTHROPIC_API_KEY }}
```

Under the same `with:` block, each example also supplies a `prompt`, which holds the review instructions, and `claude_args`, which lists the tools Claude is allowed to use. The engineer can keep this skeleton and vary the trigger, the prompt and the tool list.